# Worked Example: Did the Claude Code License Hook Block Anything?

An admin delivered this hook from the Enterprise Admin Console to Claude Code 2.1.336 or later, and collects Claude Code's log events, with computer names, in the organization's OpenTelemetry collector.

```json
{
  "hooks": {
    "PreToolUse": [
      {
        "matcher": "Write|Edit|NotebookEdit",
        "hooks": [
          {
            "type": "command",
            "command": "/opt/corp/bin/license-scan",
            "args": ["--stdin"],
            "onFailure": "block"
          }
        ]
      }
    ]
  }
}
```

The relevant event is `claude_code.hook_execution_complete`, which shows that Claude Code ran the hooks for an event. Its `hook_name` joins the event and the tool, such as `PreToolUse:Write`. The admin keeps records whose `hook_event` is `PreToolUse`, converts the counts from text to numbers, and totals `num_success`, `num_blocking`, and `num_non_blocking_error` for each `host.name`.

Suppose the totals are these sample figures:

| `host.name` | `num_success` | `num_blocking` | `num_non_blocking_error` |
| :- | :- | :- | :- |
| laptop-a | 140 | 3 | 0 |
| laptop-b | 0 | 52 | 0 |

The 52 blocks on laptop-b don't show that the scanner rejected 52 changes. `num_blocking` includes a hook that didn't run: with `onFailure` set to `block`, a missing program or a timeout blocks the tool call. The console doesn't install the program, so the admin checks whether `/opt/corp/bin/license-scan` exists on laptop-b.

The 140 successes on laptop-a need care too. The event counts all hooks for `PreToolUse` together, including the developer's own hooks, which run beside the console's unless the admin sets `allowManagedHooksOnly`.